Skills 5 and 6 of the scientific-problem-selection skill in Anthropic's Bio-Research plugin cover decision tree planning and adversity preparation, and the skill's Meta-Framework gives two red flags for them. If the project has no clear decision points, it needs more flexibility, so the researcher returns to Skill 4 (Parameter Strategy). If every failure mode is existential, the project is too risky, so the researcher returns to Skill 2 (risk assessment).